After a confusing outage at a ski resort's lift-status texting service, the on-call engineer wants a record of what happened around its Claude setup. The service runs on Claude Models on Google Cloud (Anthropic managed), the offering in which Anthropic operates the Claude API and a developer reaches it through a Google Cloud project. Her first question is whether this offering has audit log types at all.

It does. Claude Models on Google Cloud (Anthropic managed) has audit log types, and they are listed in the API reference page titled "IAM permissions for Claude Models on Google Cloud (Anthropic managed)", at https://platform.claude.com/docs/en/api/claude-models-on-google-cloud-anthropic-managed-iam-permissions. The title mentions only permissions, so the page is easy to skip when searching for logs.

She confirms that the page applies to her by checking the service's request host: `claude.googleapis.com` identifies the Anthropic managed offering.